The `ttl` key sets the lifetime of a Claude prompt-cache entry to one hour when its value is the string `"1h"`. It goes inside the `cache_control` object, the prompt caching marker of the Claude Messages API, and `type` remains `"ephemeral"` beside it. On a system text block, the one-hour form looks like this:

```json
{
  "type": "text",
  "text": "<large shared prompt...>",
  "cache_control": {"type": "ephemeral", "ttl": "1h"}
}
```